# Claude Tag audit glossary

**Claude Tag API.** A beta API, open only to Claude Enterprise organizations, that an administrator can use to inspect how Claude is configured in Slack. Its beta header is `experimental-claude-tag-2026-10-21`, and the Python SDK groups its methods under `client.beta.organization.claude_tag`.

**Audit.** A review through that API of what settings are in force in each channel, which level supplies each value, and which channels and workspaces each Bundle is attached to.

**Level.** A place that can supply a channel's setting. There are three: the channel, the workspace that holds it, and the Slack defaults.

**Slack defaults.** Values set in claude.ai for the whole organization. A channel response marks a value from this level with the source type `slack_default`.

**Built-in value.** The value that applies when none of the three levels sets one. Its source type is `default`, which is easy to confuse with `slack_default`. The first means that nobody configured the setting, and the second means that the organization did.

**Bundle.** A named set of access, such as connectors and repositories.

**Target.** One attachment of a Bundle to a channel or a workspace. Each target carries a `type` of `slack_channel` or `slack_workspace`, an `id` that begins with `btgt_`, a `created_at` timestamp, and either `slack_channel_id` or `slack_workspace_id`. Targets arrive in a paginated list, with the items in `data` and a `next_page` field beside them.

**Workspace target.** A target whose type is `slack_workspace`. Its reach includes the channels of that workspace, so an auditor maps its `slws_` ID to the workspace and every channel in it. A channel target's `slch_` ID maps to exactly one channel.